The compliance-tracking skill of Anthropic's Operations plugin, kept in the GitHub repository anthropics/knowledge-work-plugins, ends with an instruction about deliverables: "Produce compliance status dashboards, gap analyses, audit prep checklists, and evidence collection plans." These four kinds of output are what Claude is told to create when it helps track compliance requirements and prepare for audits.